The one instruction file at the top of Arjun's repository has become a problem. Every team added its rules, so a database task now carries pages about frontend styling. A colleague trimmed it to a few general lines, and then Claude Code no longer knew any team's real conventions.

Arjun has hit both ways that a single root CLAUDE.md tends to fail in a large codebase. It either grows to cover every subsystem, spending context on instructions unrelated to the current task, or it stays too generic to be useful.

Per-directory CLAUDE.md files resolve this. The root file keeps repository-wide rules, and each subdirectory adds its own. Claude Code loads the files from the working directory and its parents at launch, then loads each subdirectory's file on demand. Claude gets the shared rules plus only the conventions for the code being worked on.